**Three things to check in C# code that reads Claude API messages in v13**

Loops over conversation history need three checks after upgrading the C# `Anthropic` package to v13 (API version `2026-10-21`). First, a comparison against `Role.Assistant` becomes one against `MessageParamRole.Assistant`, and beta messages use `BetaMessageParamRole`. Second, beta content needs a null check, because a `BetaSystemMessageParam` can omit it and `BetaMessageParam.Content` can therefore be `null`. Third, `Role` and `Content` cannot be set on the union, which moves any `with` expression onto the class for the role. That class is reached through `Switch`, `Match`, `TryPickUser`, `TryPickAssistant`, or `TryPickSystem`.